Before `npx tsx quickstart.ts` can execute a TypeScript call to the Claude API, the `claude-quickstart` folder needs some preparation. The quickstart initializes it with `npm init -y`, sets its type with `npm pkg set type=module`, and then installs the library from which the `Anthropic` client class is imported. That library is the Anthropic TypeScript SDK, published on npm as `@anthropic-ai/sdk`.

```bash
npm init -y
npm pkg set type=module
npm install @anthropic-ai/sdk
```

```typescript
// first line of quickstart.ts
import Anthropic from "@anthropic-ai/sdk";
```